Sending `anthropic-beta: managed-agents-2026-04-01` is only part of what an organization needs when it wants a Claude Managed Agents agent to authenticate to an MCP server as itself. Access to this Claude API beta is also given on request, per organization, through claude.com/form/workload-authorization-grants. Both conditions, the beta header and the access request, apply to workload authorization grants (WAG), which let an agent call an OAuth-protected MCP server with no secret stored by the developer.